**My understanding is that MCP Interest Groups are basically mailing lists where you lurk and nothing gets produced. Right?**

That's mistaken on both counts. SEP-2149, the Model Context Protocol proposal on group governance (created 2025-01-15, Final), describes Interest Groups (IGs) as groups that facilitate discussion and knowledge-sharing around a topic area in order to identify problems and gather requirements. They have outputs of their own: problem statements, use cases and recommendations. Active contribution is expected in an Interest Group, just as it is in a Working Group. The difference lies in what comes out, since Working Groups deliver SEPs (Specification Enhancement Proposals), reference implementations and code. This is the design as accepted, and SEP-2149 doesn't track changes made after finalization.